After a successful role change, the Claude API sends back a record describing the member. In the example 200 response this record holds an `id` such as `user_01WxYzAbCdEfGhJkMnPqRsTu`, an `added_at` timestamp, the member's `email` and `name`, a `role`, and a `type` equal to `"user"`. For the beta Update User endpoint, `POST /v1/organizations/users/{user_id}`, that return value is a `BetaOrganizationUser` object.